The Datasite plugin for Claude, which connects Claude to a Datasite virtual data room for mergers and acquisitions deals, provides 19 tools. Its Claude marketplace listing names them as follows: `acceptDisclaimer`, `createContent`, `getAccessControl`, `getMembers`, `getProjectOverview`, `getQAStatus`, `grantFeatureAccess`, `inviteUser`, `listFolderContents`, `listProjects`, `listSubscriptions`, `manageQuestion`, `manageRole`, `searchDocuments`, `setupProject`, `updateContent`, `updateMembership`, `updatePermissions` and `uploadContent`.